Two people write marketing copy for the same accounting firm. Hana has saved the firm's style preferences on her machine, and Idris, a contractor in his first week, has saved nothing. Both want to know how their drafts will sound.

The draft-content skill, part of the marketing plugin in Anthropic's anthropics/knowledge-work-plugins repository, covers both cases. When a brand voice is configured in the user's local settings file, as Hana's is, Claude is told to apply it automatically and to inform the user that brand voice settings are being applied.

When none is configured, as with Idris, Claude is to ask: "Do you have brand voice guidelines you'd like me to follow? If not, I'll use a neutral professional tone."

In both cases the skill tells Claude to apply the specified or default tone consistently throughout the draft.